**Q: We already run Claude Desktop for our staff through the Enterprise Admin Console. Do I need a separate tool for the Claude add-ins in Office?**

No. An organization that manages Claude Desktop from the Enterprise Admin Console can manage Claude for Microsoft 365 in the same place. Claude for Microsoft 365 covers Claude for Excel, PowerPoint, Word, and Outlook. The console lets you turn on sign-in from the add-in and manage the add-in's settings.

Sign-in from the add-in is off by default, so an Owner or Primary Owner of the organization has to enable it. After that, a member who signs in to your organization from the add-in with their Claude account gets the connection and settings from the console.